**`up_to_message_id` in `fork_session()`**

`up_to_message_id` is an optional parameter of the Python Agent SDK's `fork_session()`, the function that copies a session's transcript into a new session. It takes a message UUID, such as a `uuid` returned by `get_session_messages()`, and limits the copy to the transcript up to and including that message. With its default of `None`, the fork receives the whole transcript.

```python
from claude_agent_sdk import fork_session, get_session_messages, list_sessions

sessions = list_sessions(limit=1)
if sessions:
    messages = get_session_messages(sessions[0].session_id)
    if messages:
        forked = fork_session(
            sessions[0].session_id,
            up_to_message_id=messages[0].uuid,
        )
```